**What changing `served_version_id` does for a plugin that a scan withheld**

Setting `served_version_id` through the Plugins API chooses the served version of a plugin. For an organization-owned plugin in a `manual` marketplace, pointing it at an earlier version whose content scan does not withhold the plugin returns the plugin to members. The change pins the plugin permanently, which means a fix is served only when someone chooses it. Wait until the fixed version's scan reads `pass` or `warn`, then set `served_version_id` to that version.